The IAM role behind Claude Managed Agents scheduled deployments (beta) on Claude Platform on AWS needs two sets of settings. Its trust policy allows the `aws-external-anthropic.amazonaws.com` service principal to call `sts:AssumeRole` and `sts:SetSourceIdentity`. Its permissions allow `aws-external-anthropic:CreateSession`, `sts:GetWebIdentityToken`, and `sts:TagGetWebIdentityToken`. Each scheduled run creates its session as this role.